**Nudge results for Haiku, Sonnet and Opus executors**

The advisor nudge, a user message reminding an executor model to call the beta advisor tool on the Messages API, did not help every model alike. Anthropic's testing measured task pass rates by executor:

| Executor | Change in pass rate | Guidance |
| --- | --- | --- |
| Claude Haiku 4.5 | Up roughly 7 percentage points | Nudge when it has not called |
| Sonnet | No measurable change | Attend to nudge timing |
| Opus | Slightly down | Do not nudge |

The executor is the model that does the task; the advisor is the higher-intelligence model it consults.